**Has every pre-restart pod left the cluster?**

After restarting a Claude Enterprise MCP tunnel's deployment on Helm as part of moving to a new certificate authority (CA), a finished rollout is only one of two conditions. You also need to see that no pod from before the restart is still around. Hold the tool-call test until that's true in all clusters. To look, list the gateway pods in the `mcp-tunnel` namespace by their component label:

```bash
kubectl -n mcp-tunnel get pods -l app.kubernetes.io/component=gateway
```